**Design note: the refresh service becomes the critical path**

Our agents work in sandboxes, each for a single customer billed through Linked billing, which is part of the Claude Platform OAuth Beta Service. Section 4.1(b) of the Linked Billing Beta Terms is required reading for anyone running agents this way.

**Responsibilities.** The back end keeps every refresh token and never hands one to a sandbox. It refreshes a customer's tokens and sends only the new access token onward. Delivery means writing `credentials/customer.json`, next to the `configs` folder in the sandbox's configuration directory, once before the agent starts and again right after each refresh:

```json
{
  "type": "oauth_token",
  "access_token": "sk-ant-oat01-...",
  "expires_at": 1793635200
}
```

The `expires_at` value is in Unix seconds. Agents keep running, because the Anthropic SDK picks up a new token without restarting.

**Planned change.** Once all customer requests use the customer's own token, we intend to turn off operator-only authentication, the default under which our operator service account can bill a customer with no customer token. A bug that names the wrong user profile then can't bill the wrong customer.

**Risks we accept.** A lost refresh token makes that customer unbillable until they link again. Turning off **Offline access**, clearing the default workspace, or otherwise stopping refreshes makes every customer's requests fail as access tokens expire.

**Preconditions we own.** The Claude Console confirms only `billing:attribution`, `offline_access` and a default workspace on the app. We must confirm ourselves that each linked customer has a stored refresh token and that requests with their access tokens work.